Developers who want a starting point for a customer support chat application, one where Claude answers and an indexed collection of documents supplies the background knowledge, can find one on GitHub. Anthropic's anthropics/claude-quickstarts repository holds it under `customer-support-agent`, and the project is called the Claude Customer Support Agent. The chat interface is fully customizable, and the knowledge retrieval side relies on Amazon Bedrock Knowledge Bases.